Two posts a week and one email a month is the suggested starting rate for a solo owner who has no marketing help. With an office manager alongside the owner, the rate rises to 3–4 posts a week and one email every two weeks. A business that has someone on marketing starts at 5 posts a week plus a weekly email. These three workable starting cadences come from the social-content-engine skill in Anthropic's Small Business plugin.